Marcus, a mobile developer, found a bug in a billing service he has never touched. To report it he needs two things: a rough picture of how the service retries payments, and the name of the team responsible. His usual routine is to clone the repository, skim the README and guess from recent commits.

An "Ask the Company" agent in Claude Cowork, which answers engineers' internal questions in plain English, handles both kinds of question once GitHub is connected. The GitHub connector lets Claude read code, READMEs and CODEOWNERS, and those are the materials it uses for "how does X work" and "who owns X." Whoever builds the agent adds GitHub as one of its connectors and controls Claude's permissions and access. Marcus can then ask his two questions in ordinary words.